**Review work that follows the model ID change to Claude Opus 5.6**

Updating the model ID is one step in moving Messages API code to Claude Opus 5.6. Several other steps have no version cutoff, and apply equally to a project leaving Claude Opus 4.1 and one leaving Claude Sonnet 5.6. They fall into two groups.

The first group concerns settings and wording, and it has no further conditions. Developers test several effort levels instead of assuming that one value suits the workload. This matters visibly for code from Claude Opus 5, 4.8 or 4.7, since the default effort on Claude Opus 5.6 is lower than on those models. Developers also reconsider the output token limit, the cap on how much the model can generate, and read through their prompts again. When a change alters `system` or `tools`, it should be applied in new conversations; applying it to a running conversation might require dropping the blocks that fail.

The second group depends on how the application is built. Some agents pass along a decision or a handoff note in a system message placed after tool results. On Claude Opus 5.6, such a message should get an introductory line. An agent that never sends these messages has nothing to change here.

The other design condition is the tool mix. When an application uses server tools and client tools together, its tool loop, the code that processes tool calls and their results, needs to be checked during the migration.

Consider a support agent that uses both tool types and relays supervisor decisions after tool results. All five steps apply to it. A plain summarizer without tools needs only the effort tests, the limit review and the prompt review from this set.